Row 11 of the decision table in the Compliance API's daily Security posture check describes an entry whose `status` is `failed` and whose `current_value` is `null` while your store has no attestation as `control_failed`. You read the Activity Feed again and wait 15 days before storing and flagging a placeholder for the missing activity. The clock starts at the first run that shows the `status`. On your first run for the organization there is no wait: the placeholder is stored right away, with no review.